**A correct organization ID that still returns 404**

Owen, a developer at one division of a manufacturing group on Claude Enterprise, has an Admin API key with the `read:plugins` scope. He wants to compare his division's plugin marketplace with a sister division's, so he passes the sister's ID. He has checked the ID twice and still receives a 404.

The cause is the key. On Get Plugin Marketplace (`GET /v1/organizations/plugin_marketplaces/{marketplace_id}`) in the Claude API's Plugins API, the `organization_id` query parameter can point at a different organization only for a `read:org_audit` or `read:compliance_org_data` key created for all of a parent organization's linked organizations. Any other key may pass only its own organization's ID, and naming another organization returns a 404.

Owen can keep reading his own division. The comparison needs one of those parent-wide keys, and `read:compliance_org_data` works only while the Compliance API is enabled.